**`name`, `toolset_name` and `input` in a computer use call**

`computer_toolset_20260801`, the Claude API computer use toolset, spreads each call over three fields of a `tool_use` block. `name` is the action, one of 17 member tools. `input` holds that member's parameters only, and there is no `action` field. `toolset_name` is `"computer"`, which marks the block as a computer action.

```json
{
  "type": "tool_use",
  "id": "toolu_01Sb4g7TkY9wLu3pX6zM8eQc",
  "name": "key",
  "toolset_name": "computer",
  "input": { "text": "Tab", "repeat": 4 }
}
```

Dispatch on `toolset_name` and `name` together, because a custom tool may reuse a member's name and a later toolset version may add members.